Preparing a meetup talk on cutting costs in her birdwatching chat app, a developer adds a slide about having the API explain why cached prompt reads vanish. She wants one accurate line on how that option handles data.

The option is cache diagnostics, used by sending a `diagnostics` object to `/v1/messages`. It compares two consecutive requests and reports where the prompt diverged. Its data-handling status has two parts. It is not HIPAA eligible. For zero data retention (ZDR) it is eligible on a qualified basis only, and restrictions apply to Covered Models.

Prompts and Claude's outputs are not stored, but a fingerprint made of cryptographic hashes and token-count estimates is retained briefly so that the following request can be compared against it. A slide that said only "ZDR eligible" would drop that qualification.